The gap between understanding a problem and shipping a tool for it has collapsed, according to a computer science educator in Concepción, Chile, reflecting on the Built with Opus 4.7 hackathon. "Think before you build" was what she told other builders. Once the event had ended, University of Houston researchers reached out about writing a paper together, and Anthropic reported on June 15, 2026 that her prize credits were going to further development. She is Paula Vásquez-Henríquez, and the tool is Maieutic.